**`Element.requestFullscreen()` in MCP Apps**

`Element.requestFullscreen()` is the browser call that asks for an element to fill the screen. Developers of MCP Apps in Claude should plan for it to fail in two places: in views, which are rendered instances of the app's UI, and in embedded sites, which are websites that a view loads in an `<iframe>`. One consequence is that an app shouldn't depend on a video player's full-screen button.